**The Transcripts tab**

The Transcripts tab is part of the full viewer version of `report.html`, the results page in the `/claude-api build-eval` workflow for Claude-powered apps. Clicking into a case shows the full exchange: the system prompt, every tool call and result, and the model's response. The grade and the reasoning of the judge (the model that scored the output) appear alongside. The lite report handles this differently, with each per-case row linking to that case's trace file.